Omar presses Enter, realizes he forgot to mention a file, and sends a second line right away. Later, while a slow build runs, he types a correction and wants it read without waiting for the build. His team uses Claude Code on Amazon Bedrock.

Claude Code 2.1.359 (January 5, 2027) changed both moments. A message sent before Claude starts thinking or replying began restarting the turn, so both messages get one answer. Omar's quick addition is handled together with his first request, provided it arrives before thinking or replying has begun.

For the build, the release changed behavior on Bedrock, Vertex and Foundry and with telemetry off: a message sent during a long shell command began moving that command to the background, so Claude reads the message sooner. Omar simply types his correction and sends it while the command is running.